Kwame collects reusable instruction packs for Claude Code from friends and public repositories. Before using one, he searches its files by hand for embedded terminal commands, because he wants the instructions without anything executing on his laptop. The Claude Code setting `disableSkillShellExecution` addresses this. It stops skills and custom commands from running inline shell, meaning shell commands written inside the skill or command itself.

Kwame can set it without anyone's help, since the key is allowed in any settings file. His user file, `~/.claude/settings.json`, is one option. The project file `.claude/settings.json` and the local file `.claude/settings.local.json` accept it too, and an organization can place `disableSkillShellExecution` in the managed settings it deploys.